A newsletter-curation agent runs on a schedule in Claude Managed Agents (beta). Its maintainer wants a security review that goes beyond the agent's config, and she half remembers pasting a key into a scratch file months ago.

In Claude Code, `/claude-api managed-agents-secure` covers both concerns. This subcommand of the bundled `claude-api` skill starts by fetching the guide "Secure your Managed Agents deployment". Next it reads the agent, the agent's recent sessions and scheduled deployments, and the environments and vaults that they use.

It also looks locally. By default, the skill searches files in the current folder for text resembling a secret key. The results show only the names of matching files, so she learns which file to open. If she doesn't want the folder searched, she can tell the skill to skip it. Nothing is modified during the run.